A senior engineer reviewing a teammate's runbook sees a deployment step that passes an empty value where a role name belongs, and she asks whether the stack will try to attach permissions to nothing and fail. The step comes from the Long-Horizon Coding Agent demo in the archived repository anthropics/riv2025-long-horizon-coding-agent-demo, where the first of two deployment passes is:

```bash
make deploy-infra AGENTCORE_ROLE_NAME=""
```

The demo's LEARNINGS.md explains why this is safe. The CDK stack file `infrastructure/lib/claude-code-stack.ts` gates the entire policy attachment block on this condition:

```ts
if (agentCoreRoleName)
```

With an empty role name, the block is skipped and the stack creates its other resources. The policies are attached in the second pass, after the AgentCore execution role has been created manually.